**Q: After putting my MCP server behind nginx, streamed events reach the client late and in clumps. What's the fix?**

The proxy is probably buffering the response. For the Model Context Protocol (MCP) Streamable HTTP transport, revision 2026-07-28, servers SHOULD include this header in the HTTP response when initiating a Server-Sent Events (SSE) stream:

```http
X-Accel-Buffering: no
```

The header instructs reverse proxies such as nginx to disable response buffering, so SSE events are delivered to clients immediately instead of being held back. Without it, a proxy may accumulate messages before forwarding them. That adds unwanted latency and can break the real-time nature of SSE communication.